A team with no tools connected yet can already get useful work from Claude wherever Claude has been added in Slack. Once tools are in the picture, Claude goes past writing thread replies and acts directly in them, whether they are the team's tools or a person's own. This range, from no tools to direct action in tools, describes Claude Tag.